**Finding out what went wrong in a VS Code session**

Someone looking at a crash, a blocked tool call, or a failed edit, read, slash command or MCP call got a plain statement of the problem as of December 1, 2026. A step that never ran was labeled that way, and many command permission cards, though not every one, gave the reason a command needed care or couldn't be checked. These improvements came with Claude Code 2.1.334 and applied to the new look in VS Code.